Placing an agent's sandbox on your own infrastructure is an environment setting: it determines where sessions, the running agent instances, execute, and it is known as a self-hosted sandbox. A broader step is to bring the whole service onto infrastructure you own. Within Anthropic's beta agent harness, Claude Managed Agents, that broader arrangement is called self-hosted Claude Managed Agents.